The security exercise in the Launch stage chapter of Anthropic's Founder's Playbook has two steps. Founders begin by running a Claude Code security and compliance scan against the specific frameworks their target market requires. They then feed the output to Claude and ask it to produce two things: a prioritized security remediation sequence, and a list of the documentation and controls they will need to produce to satisfy a compliance review from a prospective enterprise buyer.